Logs from a veterinary clinic's note summarizer store only two numbers per call, `usage.input_tokens` and `usage.output_tokens`. After the team let refused `claude-opus-5-6` requests move to a backup model, the logged totals began to fall short of what the first model had processed.

The cause lies in how server-side fallback reports usage. This Claude API beta feature (header `server-side-fallback-2026-07-01`) retries a refused request on another model and returns one response. The top-level `usage` counts in that response cover a single attempt, the one that produced the returned message. Tokens from different models are never added together there. The complete record is `usage.iterations`, which lists each attempt with its model and token counts. The fix is to log every entry of `usage.iterations`, and to treat the top-level figures as a description of the answering attempt alone.